At the end of the MCP tunnels quickstart on Claude Platform, the address `https://echo.<your-tunnel-domain>/mcp` leads Claude to a sample MCP server even though no public port is listening. Two containers run next to that server to make this possible, `cloudflared` and the proxy `mcp-proxy`. Together the pair is called the tunnel stack, and the quickstart for this research preview feature runs it with Docker Compose.